Sending a Claude API message on behalf of a particular user profile is a non-beta operation in C# and follows a create-then-reference order. The application creates the profile through `client.UserProfiles.Create(...)` and keeps the id that comes back. It can look profiles up later, one by id with `.Retrieve(id)` or as a listing with `.List()`. On the Messages request, the id is assigned to the `MessageCreateParams` property named `UserProfileID`.

```csharp
UserProfileID = profileId,   // id returned when the profile was created
```